**Q: I trade options fairly often. I assumed the Questrade plugin in the Claude marketplace only pulls quotes and has nothing for options data. True?**

No, that assumption is mistaken. The Questrade MCP server, which links Claude to a Questrade brokerage account, lists four market data tools in the Claude marketplace, and two of them are named for options: `get_option_chain` and `get_option_expiries`. The other two are `get_quotes` and `get_historical_data`. Options also appear outside the market data group, in a tool named `create_option_instruction`. The listing describes the plugin's market data as "real-time" in its summary line and as "live" in its longer description, and says you can get that data through conversation with Claude.